**Q: Local MCP server won't connect in the MCP Inspector. No visible error. Where are the logs?**

Open the Console tab first. When the MCP Inspector spawns a stdio server (one that runs as a process launched by the Inspector), the server's `stderr` output lands there. In the web UI it is the tab labeled **Console**. In the TUI, the Inspector's terminal interface, press `o` to reach the Console tab.

Most stdio servers write their diagnostics to `stderr`, which makes the Console tab the first place to check when a connection fails for no visible reason.